**Q: I turned on `disableNonessentialServices`. GitHub PRs still appear in the Code tab but GitLab merge requests have stopped updating. Does that mean nothing checks GitLab anymore?**

The pull request bar is behaving as designed, but your conclusion goes too far. In Claude Desktop on 3P (third-party deployments), `disableNonessentialServices` ("Block nonessential services") makes the Code tab's pull request bar stop updating or adding GitLab merge requests and Gerrit changes. GitHub pull requests continue to show.

Claude Code itself may still check GitLab or Gerrit unless a second key, `disableNonessentialTelemetry` ("Block nonessential telemetry"), is also on. That second key applies only while the app runs in third-party mode. Both are booleans that default to `false`, available since version 1.2581.0.